**Our Windows users' SSH remote sessions in Claude Desktop time out, and the error blames the network. Claude Desktop is already allowed through our firewall, so what else could it be?**

Check whether `ssh.exe` is allowed too. When a Windows device connects through its OpenSSH client, allowing Claude Desktop alone isn't enough. Your firewalls and endpoint security must allow `ssh.exe` outbound wherever they allow Claude Desktop.

The symptom is misleading. If `ssh.exe` starts but can't reach the network, its connections fail or time out, and the error points to the network or the host without implicating `ssh.exe`. Claude Desktop also has a built-in SSH client, but that client doesn't take over in this situation, so the connection keeps failing until the rule is in place.